**What can change under a Rust program that calls Claude**

A program built on the Anthropic Rust SDK depends on two things that carry versions: the HTTP API that answers its requests, and the library that builds them. The two are labeled in different styles, which makes them easy to tell apart in a conversation or a ticket.

The API's label looks like a date. All requests to the Claude API use an API version, and calls made through the Rust SDK are no exception. The basic example, `client.messages().create(params).await?`, names no version in its code, yet the request it produces has one. For the SDK version described here, that value is `2026-10-21`.

The library's label is the release number of the `anthropic` crate. It follows semantic versioning (SemVer), a convention in which the parts of a number signal compatibility, and it uses Cargo's definition of that convention, published at https://doc.rust-lang.org/cargo/reference/semver.html. One consequence deserves attention now. The SDK is in beta, and a minor release numbered below 1.0 may contain breaking changes. Code that builds against one pre-1.0 minor release may therefore need edits on the next.

Suppose an upgrade to a new minor release stops a project from compiling. That outcome is permitted during the beta and is not by itself a defect. If the developer cannot tell whether the change was intended, the place to ask is a GitHub issue at https://github.com/anthropics/anthropic-sdk-rust/issues, which also takes bug reports and suggestions.